A high school social studies teacher dreads a familiar printing problem: the question lands at the bottom of one page, and the document excerpt and writing space slide onto the next.

The `k12-lesson-plan-creation` skill (anthropics/k12-teacher-skills) has two blocks in its `lesson.json` content file for this. A `source_card` holds a primary or secondary source excerpt that students read, with title, author and date plus the excerpt text. A `group` keeps a task's prompt, stimulus, supports and answer box together so a page break never separates them. Wrapping the whole task in one `group` holds it on a page:

```json
{"type": "group", "blocks": [
  {"type": "callout", "kind": "student-task", "label": "Task", "text": "What does the author want?"},
  {"type": "source_card", "title": "…", "author": "…", "date": "…", "excerpt": "…"},
  {"type": "answer_box", "ruled": true}
]}
```